**`.claude/hillclimb/<flow>/baseline/`**

In the `/claude-api build-eval` workflow, which builds an eval for a Claude-powered app, this directory receives the pilot cases, the handful graded first to test the grading method:

```
.claude/hillclimb/<flow>/baseline/results.jsonl
.claude/hillclimb/<flow>/baseline/traces/<id>_rep0.json
```

The cases are stored as `results.jsonl` rows plus trace files holding the exchanges. Running the report builder on the flow directory then produces `report.html`, which the app's owner uses to review the pilot.